To see which Etsy listings make money, or to get a margin report, a seller can view every listing's profit and margin at its current price, calculated after Etsy fees and cost. The results appear with the lowest first. This view comes from the profit-by-listing skill in Sale & Profit Check for Etsy, a plugin listed in the Claude marketplace.